Ten minutes before a supplier call, Priya, who manages a bike shop, asks for a status overview. She has six tools connected and no time for them to be checked one after another.

Step 1 of the business-pulse skill, from Anthropic's small-business plugin, is written with that wait in mind. It instructs Claude: "Dispatch all connector calls in a single parallel batch." A connector is a link to an outside tool such as QuickBooks or HubSpot, and the skill has Claude attempt them all simultaneously. The exact mapping of which tool supplies which metric is kept in the file `reference/data_sources.md`.

Serial pulling is ruled out for a stated reason: "latency turns a 30-second skill into a painful wait." Priya's six requests go out together.